**Q: I call `streamStream()` on a Claude Managed Agents session in PHP and the script just hangs. No events, no exception. Creating sessions works fine. Is my whole HTTP client setup wrong?**

Your setup is fine for ordinary calls; the trouble is limited to streaming. PHP's default HTTP client (a PSR-18 client, meaning it implements PHP's standard HTTP client interface) is buffered, and the session event stream is open-ended, so the call never returns. Give `streamStream()` a streaming Guzzle transporter, which is the HTTP client the PHP SDK uses for that request:

```php
$stream = $client->beta->sessions->events->streamStream(
    $session->id,
    requestOptions: ['transporter' => new GuzzleHttp\Client(['stream' => true])],
);
```

Only `streamStream()` calls need this change. Other beta Managed Agents calls, such as `$client->beta->sessions->events->send()`, keep the default client.